Perspective AI, the customer research service that Claude can operate through a marketplace connector, has a cost condition attached to one kind of test. Its listing states: "Tests with AI participants use workspace credits." A user who runs such a test, where the participants are AI, should expect it to draw on the credits of the workspace.